Every branch that GitHub lets the Claude GitHub App push to, within the pull request's repository, is a branch that the session working on that pull request can push to. The pull request's own branch is not the boundary. This is the push reach of PR Steward, the agent for a team's open GitHub pull requests, when it runs in an Anthropic-hosted environment. Teams narrow it with GitHub's branch rules.